**Joining `text` blocks to get Claude's final answer**

`block.type == "text"` marks the content blocks of a Messages API response that carry readable output. To get the final answer in Python, collect all of them and join them with newlines, as the return statement of the Claude Cookbook's manual zoom-tool loop does. The loop is written this way for whichever model is passed as `model`, since a model that thinks can emit more than one text block and the answer does not always sit in the last.

```python
return "\n".join(block.text for block in response.content if block.type == "text")
```